Claude Security, in beta on Enterprise plans, connects to Git providers other than GitHub, such as GitLab, Azure DevOps and Bitbucket, through two inputs: the repository's https address and an auth token that can read the repository. The address has formatting rules. It is written in lower case, and it contains no user name, password, query or port. A valid example:

```
https://gitlab.com/group/project
```